**Q: I thought any file under 5 MiB was fine for the Claude plugin directory. Why did my 400 KiB data file get my version held?**

Two limits apply, and 5 MiB is the looser one: a file in the plugin folder that breaks it stops validation altogether. The tighter rule says every file in the plugin folder that isn't an image or a font should stay under 256 KiB. Your 400 KiB file breaks that rule, so the version is held for a reviewer with the finding **Files or downloads the validator couldn’t inspect**.

A count limit produces the same hold and the same finding: keep the plugin to 512 files or fewer. The plugin folder is the one that contains `.claude-plugin/plugin.json`, and the file checks cover everything in it, documents included.